# Filtering the session list in Claude Code agent view

In agent view (`claude agents`, a research preview), one input at the bottom of the screen both dispatches new background sessions and searches existing ones. Input that starts with a filter narrows the list as you type.

Two filters concern what a session is doing. `a:<name>` keeps the sessions running the named agent. `s:<state>` accepts a state, as in `s:working`, or a group header, as in `s:ready` for the `Ready for review` group. `s:blocked` gathers everything that is waiting on you.

Two more filters match text. `n:<text>` searches a session's name and its first prompt, so `n:login` finds sessions with "login" in either place. It requires Claude Code v2.1.287 or later, and `Ctrl+F` finds sessions by name through this filter. `o:<text>` searches results instead: `o:merged` shows sessions whose result contains "merged", and `o:` with no text lists every session that has reported a result.

References also act as filters. A pull or merge request number such as `#1234`, or that request's URL, narrows the list to the session working on it. When such a session exists, Claude Code selects its row rather than dispatching a new session. Any other URL finds the session whose first prompt contained that URL.

Filters combine when the input begins with `a:`, `s:`, `n:` or `o:` and further filters follow, separated by spaces. A session must match all of them:

```
s:blocked a:reviewer
```

This lists the `reviewer` sessions waiting on you. As long as a filter is active, groups you collapsed expand to show their matches, and one match is selected so that `Enter` opens it. Clearing the input removes the filter, and those groups collapse again.